One helper in a weather-station monitoring service hands already-encoded sensor readings to the Claude client's low-level `post` method. It ran without complaint on the 0.x releases of the `anthropic` Python SDK and breaks after the move to 1.x. The cause is the argument name. Version 0.x let raw `bytes` travel as `body=`, while 1.x always JSON-serialises that argument on `client.get/post/put/patch/delete`.

The call changes in two places. The bytes move to `content=`, and the response type comes from `httpx2`, the maintained fork of `httpx` that the SDK's HTTP layer moved to in 1.x.

```python
# 0.x
client.post("/v1/example", body=b"raw payload", cast_to=httpx.Response)

# 1.x
client.post("/v1/example", content=b"raw payload", cast_to=httpx2.Response)
```

Here `/v1/example` stands in for the real endpoint. Iterators for streaming uploads go through `content=` as well.